**Getting at datasets from Claude**

Datasets account for four of the 23 tools listed for a web data extraction plugin in the Claude marketplace on claude.com. Judging from the names, one concerns a dataset, one its items, one a list and one a schema. These tools belong to the Apify plugin for Claude, where they are called `get-dataset`, `get-dataset-items`, `get-dataset-list` and `get-dataset-schema`.